**I have commit rights on Django and I'm listed as a committer. Am I right that this puts me in one of the groups for the Claude for Open Source Program?**

Yes. You match the category that Anthropic calls core contributors: people who are a listed committer or maintainer on a recognized foundation or language project. Django is one of the examples the program names, together with CPython, the Rust team, the Node.js TSC, an Apache PMC, CNCF, Kubernetes, the Linux kernel and Rails. The list ends with "or similar," so it isn't limited to those nine. Core contributors are invited to apply for what the program offers, which is 6 months of free Claude Max 20x.